**With several threads working in one session, does only the thread that crossed the limit stop? And is its output truncated?**

No on both counts. In Claude Managed Agents (beta), a session budget is enforced between model requests, never in the middle of one. Before each model request, the platform checks the session's consumed list cost, which is the running total at public list rates.

That total belongs to the whole session, so once it reaches the cap, every thread pauses ahead of its next request. The request that carried the total past the cap was admitted while the session was still under it, and it runs to completion.